**More standard hints for MCP tools?**

*Four tool hints feels thin. I assumed MCP's annotation group had already settled on a longer list. What got picked?*

The charter of the MCP Tool Annotations Interest Group names no such list. It treats the matter as an open question in two parts: whether additional static annotations are worth standardizing at all, and which ones would serve both server authors and client authors. Static annotations stand in contrast to runtime annotations, which change between invocations.

The current set in the Model Context Protocol is `readOnlyHint`, `destructiveHint`, `idempotentHint` and `openWorldHint`. Proposals under discussion include SEP-1984, Comprehensive Tool Annotations, which the charter shows as a Draft. The group reviews such proposals and gives feedback, but it makes no binding decisions, since specification changes go through the SEP process.